**Q: We sign in to Claude Desktop with Workforce Identity. Is there an app setting to make the token last longer for long SSH remote session turns?**

No, Claude Desktop can't extend it. For single sign-on or any other in-app sign-in, only the identity provider or cloud provider that issues the token can lengthen its lifetime. With Workforce Identity sign-in, the token is valid for the workforce pool's session duration in Google Cloud, which is 1 hour by default, so that is the value to change. Claude Desktop fetches a new token when the current one is close to expiring or has been refused. A longer lifetime therefore lowers the chance that a turn begins on a nearly expired token, though it doesn't eliminate it. Longer lifetimes also go against the advice to prefer short-lived tokens.